**Q: Claude built my goals app and it's maybe 80% right. Do I have to rewrite my whole prompt and start over in a new chat?**

No, stay where you are. After Claude builds an interactive app, you can continue the same conversation with follow-up prompts to refine, expand or explore it further. Ask for the remaining 20% directly: adjust the styling, add more content, or change how the categories work. Follow-ups can also add whole features. In Claude Academy's bucket list example, later prompts request a "Make this happen" button on saved cards, a "Surprise me with something new" button, and a first-time setup screen with animations, all as additions to the app Claude had already built.